Chain 1 of the claude-for-manufacturing plugin, called RFQ to quote, takes a customer's request for a quote through to a released quote and has four gates. Gate 1 is sending the open questions, at step 4. Gate 2 is the estimator confirming bid or no-bid, at step 5. Gate 3 is confirming the design, tolerance reading and operation list, at step 8. Gate 4 is releasing the quote, at step 11. The plugin's intake form contract lists these gates.